**Decision guide: which Intuit plugin to add in Claude**

The Claude changelog entry dated December 7, 2026 named two Intuit plugins for Claude, the Intuit QuickBooks plugin and Intuit Accountant Suite. The cases below match common situations to what that entry states.

**You already use the older Intuit QuickBooks connector.** Choose the Intuit QuickBooks plugin. The changelog announced it as the replacement for the connector, which is retiring. The connector leaves Claude Marketplace on December 22, 2026, and it stops working in January 2027.

**You want answers about your business's money.** The Intuit QuickBooks plugin handles several such questions. It can show which customers owe you money and check whether you can cover payroll. It also lets you manage bills and pull your profit and loss or your cash flow.

**You are unsure whether your plan or device qualifies.** Every Claude plan includes access to the Intuit QuickBooks plugin in the US. The supported surfaces are web and desktop.

**You are an accountant.** Intuit Accountant Suite is the plugin offered to accountants, who add it from Plugins in Claude. It is distinct from the Intuit QuickBooks plugin. As of the December 7, 2026 announcement, Intuit Accountant Suite is in beta in the US.